A data analyst turned developer, Mei, already knows which tools an outside program offers to her reporting app. What she lacks is a way to say "run this one, with these inputs" and get the output back. In the Model Context Protocol (MCP), that job is done by the CallToolRequest and CallToolResult messages. The outside program is an MCP server, and the MCP client is the part of Mei's server that communicates with it. The client sends a CallToolRequest asking the MCP server to run a specific tool with given arguments. The MCP server then returns the results in a CallToolResult. In practice, her application asks the MCP client to run the tool, and the client handles both messages. This pair differs from ListToolsRequest and ListToolsResult, which only report which tools are available.